# Two command patterns for MCP tools in Claude Code plugins: a comparison

The plugin-dev toolkit in Anthropic's `anthropics/claude-plugins-official` repository includes an mcp-integration skill, whose reference `tool-usage.md` describes how plugin commands and agents call tools from Model Context Protocol (MCP) servers. Two of its common patterns are written as numbered step lists, and they differ in length and in what they do.

| | Search and Process | Multi-Step Workflow |
|---|---|---|
| Number of steps | Four | Five |
| Opening step | Search with filters | Setup: gather all required information |
| Middle steps | Filter, Transform | Validate, Execute, Verify |
| MCP calls shown | One search tool | A chain of calls |
| Closing step | Present the results | Report a summary |

**Search and Process** starts by calling an MCP search tool. The guide writes it out as follows, using an example tool name:

```markdown
Steps:
1. **Search**: mcp__plugin_api_server__search with filters
2. **Filter**: Apply additional local filtering if needed
3. **Transform**: Process each result
4. **Present**: Format and display to user
```

The local filtering in step two is conditional and happens only if needed.

**Multi-Step Workflow** makes preparations before its MCP calls. Setup collects all the information required, and Validate checks that the data is complete. Execute then runs a chain of MCP tool calls in four parts: the parent resource is created, then the child resources, then the resources are linked together, and finally metadata is added. After the chain, Verify confirms that every step succeeded, and Report gives the user a summary.

Both patterns end by showing something to the user, but only the Multi-Step Workflow has dedicated steps for checking its inputs beforehand and its outcome afterwards.